Wanting a clean slate, a QA tester ran `/clear` in Claude Code. A few minutes later she realizes that the wiped conversation held the reproduction steps she needs.

As long as she is still in the same Claude Code process, the rewind menu offers a way back. She runs `/rewind` and looks at the top of the list, where an additional entry appears:

```
/resume <session-id> (previous session)
```

Selecting it resumes the conversation that was active before `/clear` ran.

The entry is temporary. It stays available until she exits Claude Code or resumes a different session, so she should use it before doing either.